**Deprecated `id` field in `BetaDeletedExternalStorage`**

The `id` field of `BetaDeletedExternalStorage`, the object returned by the Claude API's beta Delete External Storage endpoint, is deprecated. It still appears in the HTTP 200 response and holds the External Storage ID. Code should read `external_storage_id` instead. Switching changes nothing about the data received, because `id` always has the same value as `external_storage_id`.